When several coroutines write to the same instance attributes, such as `self.responses` and `self.error_count`, an async Python client holds shared mutable state. One remedy is to stop storing results on the object and return them from the method that fetches them. Claude applied this remedy to `fetch_all()` while reviewing code with the memory tool (`memory_20250818`), in Session 2 of the Claude Cookbook "Memory & context management with Claude Sonnet 4.6", dated May 22, 2025. The corrected constructor keeps only the base URL:

```python
class AsyncAPIClient:
    def __init__(self, base_url: str):
        self.base_url = base_url
```